**It's called a "scheduled" task, so I figure it can only run on a timer. Do I need a second tool for reacting to pull requests?**

You don't. In Claude Code's **New scheduled task** dialog, the **Trigger** row offers three ways to start a cloud scheduled task. **Schedule** takes a preset frequency for a recurring run. **GitHub event** takes a repository, the event to react to, and optional filters. **API** lets an HTTP POST to the task's own endpoint start it. To give one task several triggers, click **+** at the end of the row; a PR review task could run nightly and also react to new pull requests. The feature is in research preview.